**Following a file mention inside an MCP skill**

Suppose the `code-review` skill's instructions say to read `references/checklist.md` before reviewing a diff. The Model Context Protocol (MCP) client needs a full URI and a server to ask. The server is the one that the skill originated from, as it is for every read of that skill. The URI is `skill://code-review/references/checklist.md`, which goes into a `resources/read` request. Under the Skills extension, the base used to resolve such a relative reference is the skill's root directory.